`event_delta` events carry incremental text for a previewed `agent.message` in Claude Managed Agents (beta). They follow the `event_start` that announces the message. The `event_id` field names the event being extended, and `delta.index` names the content block within it.

```json
{
  "type": "event_delta",
  "event_id": "sevt_01abc...",
  "delta": {
    "type": "content_delta",
    "index": 0,
    "content": {
      "type": "text",
      "text": "Here is the summary"
    }
  }
}
```